A solo developer wants his app to include an AI that carries out tasks, but he dreads the setup: somewhere to run the model, tools to connect, and a process to supervise.

Vibecode CEO Ansh Nanda points to Claude Managed Agents as what shortens that work. In Anthropic's case study on Vibecode, a phone-based app builder, he said: "Before Claude Managed Agents, users would have to manually run LLMs in sandboxes, manage their lifecycle, equip them with appropriate tools, and oversee their execution — a process that could take weeks or months to set up." LLMs are large language models.

He described the change this way: "Now, with a few lines of code, users can spin up that same infrastructure at least 10x quicker than before." Nanda expects the shift to drive a new wave of AI-native applications built by developers and vibe coders alike.